The file content endpoint of Anthropic's Compliance API returns what claude.ai stored for a chat attachment. For some uploads, including certain Word, PowerPoint, and PDF files, claude.ai stores extracted text. In those cases the endpoint returns that extracted text, and the original file is not available through the Compliance API.